**Q: Can I roll back `oauth.enterpriseManaged`? What happens to users whom Claude Desktop already switched to another account?**

You can turn it off again. In Claude Desktop 20.24353.0 or later, **Auto-connect with your identity provider** moves a user who had signed in to a managed MCP server with a click over to the account that the organization's identity provider names. Once an administrator switches the setting off, such a user goes back to their own account. The return is tied to two events: it happens when the access token expires or when the app restarts. A user who still appears under the identity provider's account right after your change can restart Claude Desktop.